**We'd love to run an internal session where our best Claude Code people show everyone else how they work. Is there any way to figure out who those people are without polling the whole company?**

Yes. Individual usage patterns in Claude Code usage analytics help you identify power users, who can then share best practices with the broader team. On the Usage tab, the individual usage view lists each team member's email address with the total lines of code that person accepted in the current month. You can search for particular users or click "Export" to get a CSV.

The analytics are open to Team plan Owners and Primary Owners, to Enterprise Owners, Primary Owners and Admins (subject to seat requirements), and to Claude Console users with Admin, Billing or Developer roles.